The monday.com plugin for Claude Cowork manages four kinds of monday.com objects: boards, items, docs and forms. Its marketplace listing names five areas across which this management applies, which are work management, CRM, dev, service and campaigns. In the listing's own words, the plugin lets users "Manage boards, items, docs, and forms across work management, CRM, dev, service, and campaigns."